**`response.usage.output_tokens` with Claude extended thinking**

`response.usage.output_tokens` counts Claude's full thinking plus the final answer in a Messages API response. Thinking tokens are billed as output tokens, and the bill covers all of the thinking, not the summary that comes back. In a Claude Cookbook run on Claude Sonnet 5.5, the field reported 1595 tokens, of which roughly 1077 went to thinking, while the returned summary was only 457 characters. The Python SDK exposes the count like this:

```python
print(f"Output tokens (from usage, thinking + answer): {response.usage.output_tokens}")
```